**Checking that a Claude Code mod's toast arrives on time, once**

Inès worries that her Claude Code mod, plugin code whose hooks handle events, might show its alert early or twice. Its `/countdown` hook runs a one-second `$.clock.every` timer and calls `$.ui.toast('Time is up')` at zero. She has been watching it with a stopwatch.

The mock clock in `claude-code/testing`, which moves only when the test says so, checks three seconds of behavior without the wait:

```typescript
import { expect, mock, test } from 'claude-code/testing'

test('the countdown ends with a toast', async ($, on) => {
  const clock = mock.clock(on)
  const toasts: string[] = []
  on('ui.toast', ($, e) => {
    toasts.push(e.text)
    return { value: undefined }
  })

  await $.command.run({ command: 'countdown', args: '3' })
  await clock.advance(2000)
  expect(toasts).toEqual([])
  await clock.advance(1000)
  expect(toasts).toEqual(['Time is up'])
})
```

The `ui.toast` stub stands in for Claude Code and records each text. The empty list at two seconds rules out an early toast, and the single entry at three shows that it comes once. She runs it with `claude plugin test`.